# A reply to a Java team that wants to run agent tools on its own servers

Hi Tomasz,

You asked whether your Java service can be the worker for a self-hosted environment in Claude Managed Agents (beta). With `config.type: "self_hosted"`, Anthropic runs the agent loop, and a worker process on your infrastructure claims work and executes tools. The Java SDK has no `EnvironmentWorker` and no poller, and neither do the Ruby, PHP, C# or Rust SDKs. Build the worker in Python, TypeScript or Go, or run the `ant` CLI. None of those four options supports Claude Models on Google Cloud (Anthropic managed), so tell me if you are heading there.

Your agent uses a `memory_store` resource, and that rules out `ant`: the CLI worker does not mount memory stores. You need the Python, TypeScript or Go `EnvironmentWorker`. It downloads every attached store into `/mnt/memory/<store-name>/` and syncs on an interval. Your current `cloud` sessions work differently, since Anthropic gives them a live FUSE mount at `/mnt/memory/<name>/`.

Two more jobs move to the worker. In `cloud`, the built-in tools come through `agent_toolset_20260401`. Self-hosted, the worker brings them: the `EnvironmentWorker` default, `beta_agent_toolset(env)`, or the fixed set in the `ant` CLI. Skills also stop downloading automatically. `EnvironmentWorker` or `AgentToolContext` fetches them into `{workdir}/skills/`, and that fetch needs both `client` and `session_id`.

A small Python worker next to the Java service is the simplest fit. It starts from these imports:

```python
from anthropic import AsyncAnthropic
from anthropic.lib.environments import EnvironmentWorker
```

Regards,
Ines